**Which plugin component loads on demand, runs from a slash, or takes delegated work**

When a member of a Claude Enterprise organization types `/` and a name to run a saved prompt, the plugin component behind it is a command. Instructions and files that Claude brings in once the task at hand needs them make up a skill. If Claude passes a portion of a task to a helper assistant working from separate instructions, that helper is an agent. All three can be packaged in a plugin, the extension bundle managed through the Plugins API.